`no_searchable_history` and `first_occurrence` are two different values of the `recurrence` enum in the NCR (nonconformance report) contract of the claude-for-manufacturing plugin, and the separation is deliberate. The contract cites the plugin's `absent-is-not-zero.md` file for it. Its argument is that silence reads as "no recurrence," and that this is a much stronger claim than the evidence supports.